**New to Zoom apps here. Do I make up the client ID and secret myself, and can I use one pair for testing and for the live app?**

You don't create them, and one pair won't cover both. According to the Team Chat setup guide in the Zoom plugin in Anthropic's `knowledge-work-plugins` repository, the Zoom app build flow automatically generates a Client ID and a Client Secret for both the Development and Production environments. The guide notes that the development credentials differ from the production credentials, so the values you use while developing your Zoom app are not the ones its production environment has.